**Q: I'm new to the Salesforce REST API and want @claude to look up records by keyword. Which endpoints handle search?**

The API reference in the salesforce-api skill of Anthropic's claude-tag-plugins repository lists four. `GET /search` runs raw SOSL, Salesforce's search syntax, passed in the `q` param. `GET /parameterizedSearch` is the simpler form: it takes a keyword in `q`, a repeatable `sobject`, the per-object params `{Object}.fields`, `{Object}.where` and `{Object}.limit`, an `in` param (`ALL`, `NAME`, `EMAIL`, `PHONE` or `SIDEBAR`), `overallLimit` and `defaultLimit`. `GET /search/scopeOrder` returns the user's pinned or frequently used objects, which make useful defaults for search scope. `GET /search/suggestions` gives typeahead-style suggestions and takes `q` and `sobject`. All four paths sit under `${SALESFORCE_INSTANCE_URL}/services/data/vXX.0/`.